Claude Mythos 5.2 and Claude Fable 5.2, both launched on November 9, 2026, returned a 400 error in three situations that could break code written for Claude Fable 5.1:

1. The request failed the prefix check while `prefix_mismatch_behavior` was unset. This held on every account.
2. The request used the earlier `computer_20251124` computer use tool on any platform other than Amazon Bedrock.
3. The model acted as an advisor tool executor, and the advisor was a model other than Claude Fable 5.2 or Claude Mythos 5.2.